**Checklist before launching a desktop agent on Claude Sonnet 5.5**

Work through these items before a Python or TypeScript agent with computer use goes live on Claude Sonnet 5.5. Computer use is the Claude API tool through which Claude views a desktop in screenshots and controls it with mouse and keyboard.

- [ ] **The desktop is sandboxed.** A sandboxed computing environment is a requirement of the feature. Examples are a dedicated virtual machine or a container.
- [ ] **Privileges are minimal.** The virtual machine or container runs with minimal privileges.
- [ ] **The SDK class was considered first.** The recommended starting point in Python and TypeScript is the SDK's computer toolset class, which takes each requested action, parses it and builds the result. Note in the launch record that the class is in beta.
- [ ] **The tool matches the platform.** On the Claude API and Google Cloud, Claude Sonnet 5.5 accepts only the computer toolset:

  ```json
  {"type": "computer_toolset_20260801"}
  ```

- [ ] **`computer_20251124` appears only in Amazon Bedrock requests, if at all.** Bedrock still accepts this earlier tool for Claude Sonnet 5.5. The Claude API and Google Cloud return a 400 for it.
- [ ] **`computer_20250124` is gone from the codebase.** No platform accepts it for Claude Sonnet 5.5, Bedrock included.

If the last three items turn up old tool entries, fix them before launch, since the platforms that reject those entries fail the request.